**Do all six source levels carry an identifier?**

*I'm writing a module on top of `anthropic_beta_claude_tag_slack_workspaces` and planned to pull an ID from whichever level a `model` or `reply_mode` value came from. Every level has one, I assume?*

Only four of the six do. In this Anthropic Terraform provider data source, `items.sources.model` and `items.sources.reply_mode` report the settings level behind each value. The nested schemas for the `default` and `slack_default` levels list no attributes, so there is no identifier to read from them.

The remaining levels carry identifiers. Both `slack_channel` and `slack_parent_channel` have `slack_channel_id`, starting with `slch_`. The `slack_workspace` level has `slack_workspace_id`, starting with `slws_`. For `slack_grid_channel`, a nested `slack` object holds Slack's own `channel_id` and `workspace_id`. Your module needs a case for the two levels without attributes.